# Headers of the beta count_tokens endpoint

The beta `POST /v1/messages/count_tokens` endpoint of the Claude API, which counts the tokens in a Message without creating it, lists four request headers, and each is marked optional:

- `anthropic-version` takes a string.
- `anthropic-beta` takes an array of beta names (type `AnthropicBeta`).
- `anthropic-user-profile-id` takes a string.
- `anthropic-workspace-id` takes a string.

Of the four, `anthropic-beta` is the only one whose value is an array.